Compaction at a token threshold (beta, Claude API) does not let reinserted turns keep their thinking on Claude models with preserved thinking. Reinserted turns are the recent turns that a developer puts back after pausing once compaction has run. There are two ways to handle them. The developer can strip the thinking from those turns, or can let the API drop it with this setting:

```
prefix_mismatch_behavior: "drop_block"
```